**Q: We staff our Zoom Contact Center queues with individual agents and with teams. Which scopes let an app move them in and out?**

Agents and teams have separate resources in the granular OAuth scopes reference that ships with Claude's Zoom plugin in `anthropics/knowledge-work-plugins`.

| Task | Scope |
|---|---|
| List queue agents | `contact_center:read:list_queue_agents:admin` |
| Assign queue agents | `contact_center:write:queue_agent:admin` |
| Update a queue agent | `contact_center:update:queue_agent:admin` |
| Unassign a queue agent | `contact_center:delete:queue_agent:admin` |
| Assign queue teams | `contact_center:write:queue_team:admin` |
| Unassign one team or multiple teams | `contact_center:delete:queue_team:admin` |

The single delete scope for `queue_team` serves both "Unassign a queue team" and "Unassign multiple teams in a queue".